An IT consultant supports a small print shop whose owner wants job-tracking data in the weekly report. Before agreeing, the consultant asks how Claude would actually link the new tool, and whether it would write custom code against the vendor's programming interface.

According to the report-pack skill in Anthropic's Small Business plugin, it would not. For a tool that isn't connected or listed, report-pack has Claude offer the `build-connector` skill, and it describes how that skill proceeds. First, `build-connector` checks the connector directory for the tool. If the tool isn't there, it connects through Zapier. It never hand-builds against a raw API. The consultant can expect one of two routes for the print shop's job tracker, either a connector from the directory or a Zapier connection, with the directory checked first.